To work out which metrics suit a research project, Claude is instructed to learn three things from the scientist. One is the primary goal: understanding how biology works (A), enabling new experiments or capabilities (B), solving a practical problem (C), or something else (D). Another is a 1-2 sentence picture of success in 3-5 years. The last is who would care, whether researchers in the subfield, the wider scientific community, clinicians or practitioners, industry, the public or specific communities, or all of them. This 5-minute step is Phase 1, Project Categorization, of the bio-research plugin's Optimization Function Selection skill in anthropics/knowledge-work-plugins.